**Obtaining `customer-bucket-setup-gcs.tf` in three actions**

`customer-bucket-setup-gcs.tf` sets up the Google Cloud bucket for customer-owned storage in Enterprise Frontier Safeguards (EFS, in beta). In the Claude Console's **Connect storage** dialog:

1. Select **Terraform**.
2. Enter the Google Cloud project's ID.
3. Download the file into an empty folder.

That folder is also where you run the setup commands. The dialog shows both `terraform` commands with your own values already in them.